Screenshots are how the product manager of a wedding-planning assistant shares Claude consumption today. She captures `platform.claude.com/spending/api-usage` and `platform.claude.com/spending/cost` in the Claude Console, but she can't line those pictures up against the app's own booking data.

The Usage and Cost API returns historical usage and cost data for the organization that is similar to what those Usage and Cost pages display. The difference is that access is programmatic and granular, which allows deeper analysis than the Console offers. A developer can fetch the numbers with Admin API credentials and join them to the booking tables.

This API is legacy and supported for Claude Console organizations. As the wedding app would be building from scratch, the recommended choice is the Usage and Cost Analytics API (beta), which has more grouping and filtering dimensions.